Two coworkers at a small game studio both lost the link between claude.ai/code and the Claude Code sessions on their desks. Each browser showed a **Remote Control disconnected** or **Can't reach** message, yet they needed different fixes.

Remote Control is the Claude Code feature that connects a browser or app to a session running locally, and the right recovery depends on the state of Claude Code on that computer. Aiko walked to her desk and found her interactive session displaying a `Remote Control disconnected` line. In that case, the line gives a reason, and she follows the reconnect steps for that particular reason. Ben found that his terminal window had been closed and Claude Code wasn't running at all. His fix is to start Claude Code again and bring the session back, because the session stays offline while the `claude` process is stopped.